**Seeing how a plugin loads where people will use it**

When a plugin's users will run it on more than one surface, trying it on just one leaves the others untested. A developer preparing a submission to the Claude plugin directory should work out which surfaces those users will use, then load the plugin on each of them before submitting. Passing the developer portal's automated validation and scan isn't a substitute, as those checks cover the plugin's construction. The pre-submission step that covers this is loading the plugin on each surface.